Ingrid has just taken over a museum's web analytics from a predecessor who left no notes. She has no idea whether the account was configured sensibly, and she would like a full review before trusting any report that comes out of it.

The skill that fits is `ga4-property-audit`, part of the Google Analytics Skills by PaidSync.ai plugin in the Claude marketplace. It audits a Google Analytics 4 (GA4) property end to end. The listed coverage includes property settings, data streams, enhanced measurement, data retention, key events, custom dimensions, the Google Ads link and internal traffic.

Ingrid can have the audit work from GA4 exports or live through the plugin's bundled PaidSync connector. If it turns up setup problems, a separate skill in the same plugin, `ga4-tracking-fix`, fixes problems found in an audit, one approved change at a time.